Live previews change the moment at which assistant text becomes visible on a Claude Managed Agents event stream. In the default mode, the stream holds the text back and emits it as a buffered `agent.message` event only after the model request that produced it has finished. With previews enabled, the same connection also receives text fragments while the model is still generating, so an interface can render the reply piece by piece. Previews are best effort and may stop early under load, while the buffered `agent.message` still arrives complete on a normal turn and remains the authoritative record.